Throughput, not price, is the constraint when measuring many Claude prompts ahead of time. The measurement is free, while the number of calls allowed per minute depends on the usage tier: 5,000 on Start, 10,000 on Build and 20,000 on Scale. A pipeline making 15,000 checks a minute would fit within Scale but exceed Build and Start. If the tier's allowance falls short, a higher limit can be requested. These requests-per-minute figures apply to the token counting endpoint, `/v1/messages/count_tokens`.